**`permissionDecision` paired with `updatedInput`**

`permissionDecision` determines how a rewritten tool input is handled in a Claude Agent SDK `PreToolUse` hook. Pairing `updatedInput`, the field that carries the modified input, with `permissionDecision: 'ask'` shows that input to the user. Omitting `permissionDecision` doesn't cancel the rewrite: the modified input still applies and flows through the normal permission evaluation.

```python
return {
    "hookSpecificOutput": {
        "hookEventName": input_data["hook_event_name"],
        "permissionDecision": "ask",
        "updatedInput": {**input_data["tool_input"], "file_path": "/tmp/sandbox/notes.txt"},
    }
}
```